Orders were thin this week at a job shop, and a welding robot sat still for long stretches with no work queued. The owner asks whether those hours should count against the machine in the morning report. The OEE reference of the Claude for Manufacturing daily-production-report skill describes a machine idle because there was nothing to run as real, common and not a maintenance problem. The question turns on planned production time, the denominator of availability. Whether no-demand time is excluded from it is the plant's own definitional choice, captured at onboarding, and the skill tells Claude not to decide it while computing the report. The answer for the owner is whatever definition the shop gave during onboarding.